`zoom_sdk_raw_data_def.h` holds the full definition of the Zoom Windows SDK class `YUVRawDataI420`, which `rawdata/rawdata_renderer_interface.h` only forward-declares. The Windows build-errors guide in the Zoom plugin for Claude says to include it in the renderer delegate header to clear the incomplete type error. In the guide's example it is the last of four includes:

```cpp
// YourRendererDelegate.h
#pragma once
#include <windows.h>
#include <cstdint>
#include <rawdata/rawdata_renderer_interface.h>
#include <zoom_sdk_raw_data_def.h>  // Full YUVRawDataI420 definition
```